**Q: So I've been poking at dashboards in TDengine IDMP, and I figured the dashboard skill in the Claude plugin manages a dashboard and its panels as one lifecycle. Is that how it works?**

It isn't. The idmp-dashboard skill in the TDengine IDMP Plugin, listed in the Claude plugin marketplace, keeps the dashboard lifecycle separate from the panel lifecycle. On the dashboard side, the skill is for listing dashboards, reading their details, updating their layout and order, and templating stable dashboards. Generating recommended panels and creating panels from prompts are listed under another skill in the plugin, idmp-ai.